An internal auditor at an insurer worries that a suggested approval could become final while nobody is looking. She wants the last stage of the workflow spelled out step by step.

That stage of the Prior Authorization Review Skill, in Anthropic's Claude for Healthcare plugin, is Subskill 2, Decision & Notification. It loads the assessment produced by Subskill 1 (Intake & Assessment) and presents the recommendation for human review. The professional must explicitly confirm, reject, or override the AI recommendation, and "No decision is finalized without human action." Subskill 2 generates an authorization number if the request is approved, or documentation requests if it is pended. It also creates a provider notification letter and documents a complete audit trail, which is the record the auditor would examine.